**Returning more than text from an Agent SDK custom tool**

A tool that produces a picture, a generated file, a link, and a written explanation can send all of them back in a single response. In the Claude Agent SDK, each item becomes a block of type `text`, `image`, `audio`, `resource`, or `resource_link`, and different types may sit side by side. Python handlers have limits here, since that SDK discards audio blocks and binary resources with a logged warning. The place all these blocks go is the tool result's `content` array.